**Sorting out the four building blocks**

At a whiteboard, engineering lead Hana is planning an assistant that tidies research data for a university lab. Her team keeps tangling four questions: who the assistant is, where it works, what counts as one job, and how progress gets reported.

Managed agents on Claude Platform, which are agent loops run on Anthropic's infrastructure, answer each question with one primitive, in this order:

1. **Agent** is the persona: model, system prompt and toolset. It is reusable across many runs.
2. **Environment** is where the agent runs: cloud or self-hosted, plus networking config.
3. **Session** is a single run of an agent inside an environment, and it is the unit of work.
4. **Events** are the messages flowing in and out: the agent's actions, tool calls, results and replies.

Hana's team therefore defines one data-tidying agent and starts a session for each dataset.